`match` is the object within a federation rule that holds its matcher fields. A federation rule binds an external OIDC identity to Anthropic, and all populated matcher fields must pass. The Claude API's beta Update Federation Rule endpoint returns `match` with four fields: `audience`, `claims` (a map of names to strings), `condition` and `subject_prefix`. Setting `match` in an update replaces the object as a whole. The endpoint requires an OAuth access token with the `org:admin` scope and does not accept Admin API keys.

```json
{
  "match": {
    "audience": "audience",
    "claims": {
      "foo": "string"
    },
    "condition": "condition",
    "subject_prefix": "subject_prefix"
  }
}
```